**Does the Claude Desktop export include Claude Code sessions I ran from my terminal?**

No. A Claude Desktop on third-party (3P) export doesn't move Claude Code sessions that you started in a terminal, and it doesn't move Claude Code's own settings and plugins either. Don't confuse these with Code sessions in the Claude Desktop app. The export can move those, as long as you copy and trust their folders on the new device before you import, with exceptions such as sessions on an SSH host, in Windows Subsystem for Linux (WSL), or in a folder on a mapped network drive on Windows.